A logistics developer named Amara has a NumPy array with one relevance score per tool in her Claude application. Her first attempt at picking winners printed the weakest candidates first and dropped the scores along the way.

The Python recipe "Tool search with embeddings" in the Claude Cookbook (November 24, 2025) shows the ranking step she needs. It sorts the indices of the similarity scores, keeps the last `top_k`, and reverses them so the best match comes first. Each result pairs the tool definition with its score as a plain float:

```python
top_indices = np.argsort(similarities)[-top_k:][::-1]

results = []
for idx in top_indices:
    results.append({"tool": TOOL_LIBRARY[idx], "similarity_score": float(similarities[idx])})
return results
```

`similarities` holds the cosine similarity between the query and each tool, `TOOL_LIBRARY` is the list of tool definitions, and `top_k` is the number of tools to return.